Above-grade wording puts a second question inside the first, and a student can end up on a wrong choice that reports a misconception they don't have. To prevent this, Anthropic's `k12-check-for-understanding` skill has Claude write "find" instead of "determine" and "split into 4 equal parts" instead of "partitioned into fourths", while keeping taught terms such as numerator, denominator and equal parts at grade 3. The rule reaches directions, choices, stems and figure `<title>`/`<desc>` strings. Teachers still see the adult-worded standard, quoted exactly in the meta block.